**Back at my desk this morning. How do I pick up the task I left on the remote box, and what if it died?**

Open the task's SSH session in Claude Desktop to continue the work that Claude Code was doing on the remote machine. If the task stopped before it finished, for example with the message `Claude Code on <host> stopped when its sign-in ended`, select **Try again** or send a message in the same session. One case calls for a different step: when the session shows `Claude can’t edit files`, start a new session instead.